**Claude Code error: `not yet supported in a marketplace entry`. My entry's `hooks` points to a JSON file. Fix?**

A plugin entry in `marketplace.json` accepts only one form for `hooks`: an inline object whose keys are hook event names and whose values are arrays of matchers. A file path in that field makes Claude Code report an error for the plugin, such as the one you saw, and writing an array there fails the same way.

Either write the hooks directly into the entry as that inline object, or move them out of the marketplace file. Hooks that live in a file belong to the plugin itself, in its own `hooks/hooks.json` or its `plugin.json`.